Disabling `javascript_exec` doesn't by itself stop script from running in a page controlled by the beta browser toolset of the Claude Python or TypeScript SDK. A second route looks like ordinary navigation, which slips past a `confirm` callable that asks only about `javascript_exec` and `file_upload`. That route is a `navigate` call carrying a `javascript:` URL. Refusing such URLs is required of the driver that operates the browser, and Anthropic's example URL policy for `navigate` rejects them ahead of `confirm`.